# Code review: a request builder for long conversations

This Python snippet builds a body for the Claude API. The author sends it to the beta `POST /v1/messages/count_tokens` endpoint and then to `POST /v1/messages`. The variables hold configuration objects defined elsewhere.

```python
body = {
    "model": model_id,
    "messages": history,
    "compaction": compaction_config,
    "context_management": context_config,
    "cache_control": cache_config,
    "output_config": {"effort": "maximum"},
}
# The count tells us the size after compaction
```

**Blocking: two parameters conflict.** `compaction` cannot be combined with `context_management`. The latter governs how Claude manages context across multiple requests, for example whether function results are cleared. Choose one of the two for this request.

**Blocking: the comment is wrong.** The counting endpoint accepts `compaction` and ignores it. Its result measures `history` exactly as sent.

**Blocking: expect a different response shape.** With `compaction` set, `POST /v1/messages` becomes a compaction request. The conversation is summarized, and the response contains nothing but a `compaction` block, with `stop_reason` equal to `"compaction"`. Later requests should put that block first in `messages`, replacing the messages it summarizes.

**Blocking: invalid effort value.** `output_config.effort` sets how much effort the model spends on its response, and it accepts `low`, `medium`, `high`, `xhigh` or `max`. Replace `"maximum"` with `"max"`, bearing in mind that higher levels may analyze more thoroughly but take longer.

**Approved: top-level `cache_control`.** Set at the top level of the body, it automatically places a cache_control marker on the last cacheable block in the request. The counting endpoint accepts it too.